Support tickets at a meal kit company describe an assistant that forgets a changed delivery day, but only after a long back-and-forth. Noor writes a test that asks for the change as the first message. It passes on every setup she tries, and she can't tell which one fixes the bug.

Anthropic's commerce agents guide (Ali Shazal and Matthew Koen, September 2, 2026) says most teams fail to properly test the injected state, meaning the history constructed before the test message. A case should encode the preconditions of a failure, not just the task.

If a behavior only emerges after a busy first turn with several tool calls, or after a contradiction earlier in the session, a clean-state case passes on every config and provides no meaningful data. Noor's case needs the long history and the earlier, conflicting delivery day built in.